A beekeeper dictates a hive note while the agent is still busy with the previous one, and then the phone loses its connection. After the app recovers, that note stays marked as waiting even though the agent has clearly acted on it. The recovery code had recorded every past event as already seen.

In Claude Managed Agents, a history entry without `processed_at` is still queued, and the live stream delivers it once it is processed. If its ID is already in the seen set, the dedupe check discards that delivery. The TypeScript history pass therefore skips such entries:

```ts
const seenEventIds = new Set<string>()
const stream = await client.beta.sessions.events.stream(session.id)

for await (const event of client.beta.sessions.events.list(session.id)) {
  if (!event.processed_at) continue
  seenEventIds.add(event.id)
  handle(event)
}
```

`handle` is the app's own function. The stream is opened first so that it buffers server-side while the history is read.